Mei, a QA engineer, has the correct full URL for her department's plugin repository on GitHub Enterprise Server (GHES). Even so, Claude Code blocks `/plugin marketplace add` with a policy error.

A policy error here means her organization has restricted marketplace sources, the places from which developers may add plugin marketplaces. The remedy lies with an admin, who adds a `hostPattern` entry for the GHES hostname in managed settings. Mei sends this example along with her request, to be adjusted to the real hostname:

```json
{
  "strictKnownMarketplaces": [
    {
      "source": "hostPattern",
      "hostPattern": "^github\\.example\\.com$"
    }
  ]
}
```

That entry allows all marketplaces from the instance, so she can then run her command again. Team and Enterprise plans are the ones with GHES support.